How would a proposed portfolio transition change under different estimated levels of realized capital gains? An advisor can approach that question by reviewing several potential scenarios for moving a client into a new investment strategy. Comparing tax-budget scenarios in this way is one of the uses suggested in a Claude marketplace listing for a connector available only to existing 55ip clients, namely J.P. Morgan Asset Management (55ip).